A finished content block and a finished message are signaled by different events when a Claude API response is read over raw HTTP as Server-Sent Events (SSE). Neither signal carries much data. The end of a block includes an `index` identifying that block, and the end of the message includes only a type:

```
data: {"type":"content_block_stop","index":0}
data: {"type":"message_stop"}
```

The first payload, which closes block 0, is the `content_block_stop` event. The second, which closes the entire message, is `message_stop`.